**A credential's paths changed, but the alert stayed quiet**

An alert built on credential events alone won't fire when someone edits only the `path_prefixes` of a Claude Tag Bundle credential. Changes to the name, the hosts, or `auth` do reach `ccr_agent_proxy_credential_updated`, listed in `updated_fields` as `display_name`, `host_constraint` (meaning `allowed_hosts`), and `auth`. A path-only edit is written to the Activity Feed under the rule event `ccr_agent_proxy_rule_updated`, so the alert has to include that type. The beta Claude Tag API is for Claude Enterprise organizations only.